A Python program that calls the Claude API can receive its Developer API key in two ways. When the application loads the key from a secrets manager, it hands the value to the client constructor:

```python
client = Anthropic(api_key=key_from_your_secrets_manager)
```

When the key lives in the process environment, no argument is needed:

```python
client = Anthropic()
```

The second form works because the SDK looks the key up in the variable named `ANTHROPIC_API_KEY`. The Claude CLI takes its key from that same variable.